**A snippet wraps its Claude calls in `using (fallbackState.Use())` but never shows where `fallbackState` comes from. How do I make one?**

Call `BetaFallbackState.Create()`. The object it returns is the per-conversation state for `BetaRefusalFallbackHandler`, the Anthropic C# SDK handler (namespace `Anthropic.Helpers`) that falls back to another model after a refusal. The `using` block is what puts that state in scope:

```csharp
var fallbackState = BetaFallbackState.Create();

using (fallbackState.Use())
{
    // this conversation's requests
}
```

Since the state is per conversation, each conversation gets its own object. The handler itself is set in the `Handlers` of the platform's client and is meant for platforms other than the Claude API and Claude Models on Google Cloud (Anthropic managed). A `claude-sonnet-5-5` request that sends `between_tools` can't use the handler.